Ravi's company sells a note-taking bot that joins customers' Zoom meetings, and those meetings belong to other accounts. He needs to know what the bot has to present when it joins.

The Zoom plugin's Linux Meeting SDK guide states that, beginning March 2, 2026, apps joining meetings outside their own account must be authorized. It lists three tokens, and the app uses one of them in JoinParam, the structure that holds the join parameters:

- App Privilege Token (OBF), set as `app_privilege_token`, which is recommended for bots.
- ZAK Token, short for Zoom Access Key, set as `userZAK`.
- On Behalf Token, set as `onBehalfToken`, for specific use cases.

Ravi's product is a bot joining outside its own account, so the guide's recommended choice for him is the App Privilege Token in `app_privilege_token`.